Who a company's key competitors are, what share of the market it is estimated to hold, which competitive advantages (moats) it has, and where its weaknesses and vulnerabilities lie: these four topics form one part of a competitive analysis in the research-agent demo of Anthropic's anthropics/claude-agent-sdk-demos repository. The demo's `/competitive-analysis` slash command places them third among its five framework parts and names that part Market Position.